**Planning a task around the libraries already in the sandbox**

Only what ships with the sandbox can be imported by code that Claude runs there, so a prompt asking it to install another package first won't get that package. A script that tries to call an external URL is blocked for the same reason. Outbound requests are prohibited and internet access is switched off entirely, a security measure of the Claude API code execution tool's container.